# Decision guide: which content type does a system message need?

In the Claude SDKs for API version `2026-10-21`, a message with the `system` role has a dedicated type, and its content is narrower than that of user and assistant messages. Two questions settle the choice: your language, and whether you call the beta surface.

| SDK | Non-beta blocks | Beta blocks |
| --- | --- | --- |
| C# v13 | `TextBlockParam` | `SystemMessageContentBlock` |
| Go v2 | `TextBlockParam` | `BetaSystemMessageParamContentUnion` |
| Java v3 | `TextBlockParam` | `BetaSystemMessageParam.Content.SystemMessageContentBlock` |

**If you write C#,** the holders are `SystemMessageParamContent` and `BetaSystemMessageParamContent`, each taking a string or a list of the blocks in the table. General lists, `List<ContentBlockParam>` and `List<BetaContentBlockParam>`, don't convert to them. The general content classes were renamed too: `MessageParamContent` to `MessageContentParam`, and `BetaMessageParamContent` to `BetaMessageContentParam`.

**If you write Go,** `Content` is a slice of the listed type. The beta union holds `text`, `tool_addition`, or `tool_removal` blocks, and `NewBetaSystemMessage` requires it in place of `anthropic.NewBetaTextBlock("Be brief.")`:

```go
anthropic.BetaSystemMessageParamContentUnion{OfText: &anthropic.BetaTextBlockParam{Text: "Be brief."}}
```

**If you write Java,** `addSystemMessage` accepts `SystemMessageParam.Content`. For a list of text blocks, call `builder.addSystemMessageOfBlocks(List.of(textBlock))` without wrapping them in `ContentBlockParam`. The beta block class offers `ofText`, `ofToolAddition`, and `ofToolRemoval`.

**If you need `ClearAt` or `OutputConfig`,** build a `BetaSystemMessageParam`. C# v13 defines both on that class alone. Go v2 moved them there from `BetaMessageParam`, and renamed the `BetaMessageParamClearAt` type and constants to start with `BetaSystemMessageParamClearAt`.